**Q: If the fancy viewer is missing, am I left with no eval report at all? Using the Claude API skill for the first time.**

You still get one. `build-report-lite.mjs` is always extracted with the skill and serves as the fallback when the full viewer, `build-report.mjs`, is absent. It runs with `node` or `bun` and produces a single static `report.html` containing:

- a per-variant summary
- a sortable per-case table showing the primary metric per variant, split, tags and prompt
- a link to each trace file

Two things are left out: transcripts are not inlined, and there are no charts. To see what happened in a particular case, follow its link and read the trace file directly.